Developers who type-check Ruby with Sorbet or get editor help from the Solargraph language server saw several changes in Anthropic's Ruby gem on 2025-04-08. Sorbet parameters accepted `AnyHash` types consistently, Solargraph generics were supported, and the gem started shipping with its typing manifests included. One item was breaking: Sorbet type definitions moved to tagged enums. All of this arrived in Anthropic Ruby SDK version 0.1.0-alpha.1.